An infrastructure engineer at a freight-tracking company gets a request from the web team: their new Claude account login needs a token that proves the server is who it says it is. Configuring the company's identity provider, he reaches the audience field and doesn't know what belongs there.

Sign in with Claude, a beta feature of Claude Platform, lets an app authenticate to `auth.claude.com` with a client assertion. This is a short-lived JSON Web Token (JWT) issued by your own identity provider. Its `aud` claim must be the value labeled **Expected audience**, which appears on the app's **Client authentication** tab.

He opens that tab for the registered app, copies the **Expected audience** value, and has the identity provider issue JWTs with it as `aud`. The back end presents the JWT when it exchanges the sign-in code at the token endpoint, `https://auth.claude.com/v1/oauth/token`.